**`stop_reason.type` and `stop_details` on an idle event**

`stop_reason.type` on a `session.status_idle` event tells a Claude Managed Agents client with async tools whether to keep reading. At `requires_action` the turn continues, and any other value means it is over. `stop_details` is present only on some idle events, and its `type` says why the turn stopped early, such as a refusal. A `session.status_terminated` event ends the turn too.

```python
def turn_is_over(event) -> bool:
    if event.type == "session.status_idle":
        if event.stop_details:
            print(f"Stopped early: {event.stop_details.type}")
        return event.stop_reason.type != "requires_action"
    return event.type == "session.status_terminated"
```